Claude Tag, the Claude app that works in Slack channels, is not covered by Anthropic's Business Associate Agreement (BAA). A healthcare organization using it should connect only tools that never hold protected health information (PHI). Suitable examples are the organization's code host, its issue tracker, and its internal documentation. Electronic health record systems, clinical systems, and patient communication tools stay unconnected. Email and calendar count as PHI-bearing by default and also remain unconnected until the compliance team confirms otherwise.